A company that makes project-planning software has a working integration with Claude, but only the handful of customers who received a setup email are using it. Leila, the partnerships manager, wants more people to be able to get it without her team contacting each of them.

Claude's Connectors Directory is the route. The integration is an MCP server, built on the Model Context Protocol (MCP), the open standard created by Anthropic for AI applications to connect with tools and data sources. People who add such a server to Claude see it as a connector. Organizations can submit their MCP servers to the Connectors Directory for broader availability. Leila's next step is to have her engineers go through the directory's requirements and then submit the connector on the company's behalf.